The `-v` option on `docker compose down` deletes the database of a self-hosted Claude Managed Agents deployment that runs on Docker Compose. When you stop the old stack during an upgrade, run plain `docker compose down` with no `-v`. The risk continues after the switch, because the old release's Compose directory and the new one control the same stack. Running `docker compose down -v` from either location removes the database.